Where should a developer look for the prompt behind Claude Fable 5.1 on claude.ai and the Claude apps? The place is the Claude Platform release notes. Start from https://platform.claude.com/docs/en/, add `release-notes/`, then `system-prompts/`, and finish with `claude-fable-5-1`. The result, https://platform.claude.com/docs/en/release-notes/system-prompts/claude-fable-5-1, is the published Claude Fable 5.1 system prompt.